**From solution concept to prototype**

In Anthropic's guide "The Founder's Playbook: Building an AI-Native Startup," the Idea stage is the period in which a founder gathers evidence that a problem is real and that a proposed solution addresses it. Its final two activities are designing the solution concept and building a prototype.

The guide treats the design of the solution concept as a reality checkpoint. Validation may have revealed a problem that differs from the one the founder originally assumed, and the design has to address the revealed one. Founders use Claude to challenge the concept with three questions: what the gaps are, what alternatives exist, and what would have to be true for the solution to work at scale. An accompanying exercise narrows the inquiry. The founder presents the concept to Claude and asks for the three assumptions on which the design depends most heavily, then asks what would have to be true for each to hold and what the consequences are if any one of them doesn't.

Claude Code, the agentic coding environment, enters the Idea stage once the founder has both a validated hypothesis and a stress-tested solution concept. Its task is to generate a lightweight prototype, which the guide defines as "the minimum surface area needed to put your idea in front of a real human and get a genuine reaction." The prototype is not yet a real-world product. It is a functional sample of the idea for use in customer and investor conversations.

The MVP stage comes next. There the founder's guiding question moves from "Is this worth building?" to "What exactly should we build first?", and the guide says AI's primary role shifts from research partner to construction crew.